`configs` on a client toolset entry (computer use or browser use, in the Claude Messages API) is an object keyed by member tool name. Each value takes only `enabled` and `defer_loading`. A member left out keeps its defaults, and an absent value, `{}` and a restated default all mean the same thing. The API rejects an unknown member name, any other field in a value, and a `configs` that disables every member.

```json
"configs": { "javascript_exec": { "enabled": true } }
```